**Do I have to run commands or install a plugin to use the NPI Registry in Claude? I'm just one person using the app.**

No commands are needed. An individual Claude user connects the NPI Registry connector from the settings:

1. Navigate to Settings > Connectors.
2. Find "NPI Registry".
3. Click "Connect".

Once it is connected, Claude can validate, look up and search US healthcare providers by National Provider Identifier (NPI). The plugin commands you may have seen are for Claude Code users. Organization owners on Team and Enterprise plans have their own route, through Admin settings > Connectors.